A Claude Code cloud session doesn't have to begin on a repository's default branch, and it doesn't have to begin with a repository at all. To pick up work on a feature branch at claude.ai/code, change the branch in the control placed after the repository selector. To begin with no repository, open the repository selector at claude.ai/code and choose the option labeled **No repository** or **Start from scratch**.